Editing the top-level system prompt during a Claude API conversation invalidates the system and messages caches. To give new instructions and keep those cache hits, add them after the cached history instead:

```json
{"role": "system", "content": "Keep replies under three sentences."}
```

Placed in `messages[]`, this is a mid-conversation system message. It works without any beta header on Claude Haiku 5.5, Claude Sonnet 5.5 and 5.6, Claude Opus 4.8, 5, 5.5 and 5.6, and versions 5, 5.1 and 5.2 of both Claude Fable and Claude Mythos.